**Q: I stepped away from my desk for a while and Claude for Government wanted me to log in again when I got back. Is something broken? Can the timing be changed?**

Nothing is broken. A Claude for Government session, which is the sign-in created when you log in through a browser or a Claude application, expires after a period of inactivity. Once that happens, the browser tab or application prompts you to sign in again. The length of the period is adjustable: your agency or organization can change it with the **Session idle timeout** setting. If the timing doesn't suit how you work, they are the ones who can change it.